Figures that arrive in an email thread can go straight into an Excel model that the user has open, and a letter of intent attached to a message can be opened in Word with the surrounding thread already available to Claude as context. Both tasks link email to another Microsoft 365 app, and both rely on the Claude for Outlook add-in working alongside the Excel or Word add-in in cross-app mode.